**Can I take the budget off a scheduled deployment? I heard removing a budget is a one-way door.**

You can remove it, and on a deployment it's reversible. In Claude Managed Agents (beta), the `budget` on a scheduled deployment is the spending cap copied to each session it starts. Send `"budget": null` to clear it. Unlike with a session, you can set a budget on the deployment again later.

The spelling depends on your SDK:

- Python: `budget=None`
- TypeScript: `budget: null`
- Ruby: `budget: nil`
- Java: `.budget(Optional.empty())`
- C#: `Budget = null`
- CLI: `--budget null`

In Python, the full call is:

```python
client.beta.deployments.update(deployment.id, budget=None)
```

The change applies to runs started afterward.